### Unattended Claude Code runs that exit on a rejected gateway session

Non-interactive runs, background sessions, other unattended sessions, and `claude` subcommands (with `claude auth` as the exception) all terminate when the Claude apps gateway you signed in through refuses the stored session. Recovery takes three steps: launch `claude` within that same environment, sign in using `/login`, and execute the original command again. Claude Code's exit text for this situation names the gateway's address and reads ``Cloud gateway <url> no longer accepts this session. Start `claude` and sign in again with /login.``